`jsonschema` struct tags describe a tool's input for `BetaToolRunner`, the beta helper in the Claude API's Go SDK that runs tool use loops automatically. The developer declares an ordinary Go struct, tags its fields, and the SDK generates the tool's input schema from those tags. In this struct, the tag marks `city` as required and attaches a description to it:

```go
type GetWeatherInput struct {
    City string `json:"city" jsonschema:"required,description=The city name"`
}
```